The Taokeh connector, which links Claude to the Taokeh accounting software for Malaysian small businesses, uses OAuth for sign-in. Before anything is granted, a consent screen names the company and the access the user is giving. Each connection is bound to that one company, the one named on the screen.